Comments on a Page owner's organic Facebook posts can be triaged and given draft replies by a skill in the Facebook Posts Skills - Automations.app plugin, found in the Claude marketplace. The comments have to be supplied, the posts have to be owned ones, and the drafted replies are human-reviewed and privacy-respecting. That skill is named facebook-post-community-response-triage, and its listing restricts it to organic Page posts, ruling out Ads, Reels and publishing.